**Q: Halfway through tuning my Claude app against its eval, a teammate updated our dependencies. Is my original baseline score still usable?**

No, take a new baseline. The baseline, the score of the unmodified app, should be recorded together with an environment fingerprint made up of the repo commit, the lockfile hash, any local patches or stubs, the disabled tools and the model id. Re-verify that fingerprint before each hill-climbing round's run. A dependency update that changes the lockfile hash changes the fingerprint, and a changed fingerprint means re-baselining. The comparison with the old number is broken either way, whether the new round appears to score higher or lower.